**What belongs in a cost estimate for a Claude app eval? I ran a small pilot and I'm staring at the rows.**

Compute three things from those pilot rows.

1. **Tokens per case**, as measured: input plus output. If a model grades the outputs (an LLM judge), add the judge's input and output tokens too.
2. **Dollars per full run**: those tokens multiplied by your provider's per-token prices.
3. **Wall-clock time per full run**, scaled up from how long the pilot took.

Report the token figure as `min / median / max` per case. A single mean conceals the spread, so a reader can't tell whether every case costs about the same or a few long agentic cases use far more tokens than the rest.